**Auto mode: default push and pull request behavior**

Auto mode in Claude Code, the permission mode that uses a classifier in place of routine prompts, by default lets Claude push to the repository you're working in without asking. The repository's default branch is included. Claude can also open pull requests in that repository when your task asks for one. Not every push or pull request goes through: a push containing a secret is blocked, for example, and so is a pull request to another repository.